**`thread_already_continued` compared with `thread_continue_in_flight`**

`thread_already_continued` and `thread_continue_in_flight` are both 400 errors from message threads, the Claude Messages API beta (header `message-threads-2026-08-12`) in which each response `id` can be continued once. Both point to a different `id` than the one sent. After `thread_already_continued`, put the latest response `id` in `previous_message_id`; if you never received that `id`, replay the full conversation in a new create request. After `thread_continue_in_flight`, wait for the other request and continue from the `id` it returns, or replay.